Shortening review-file retention on an Enterprise Frontier Safeguards (EFS) bucket reaches files that are already stored, so older files can expire and earlier versions can be removed. The number should exceed the time to respond to a case (Anthropic can supply it) by at least 8 days, since expiry does not wait for a review to finish. It applies to objects named `review-` and onward, from the moment of writing or replacement, with summaries capped by `TranscriptsExpiryDays`. The CloudFormation parameter, 2555 by default (about 7 years) and 1 to 9999 in range, is `ReviewExpiryDays`.